A computational biologist has a list of candidate genes from a screen and must advise which ones deserve follow-up. He wants to see whether each can be reached with a drug, whether safety concerns are known, and which medicines or studies already involve it. GeneCore, the gene collection in the Amass Connector for Claude, is the relevant part of that product. According to the Amass listing in the Claude marketplace, GeneCore holds 42K+ human genes enriched with target intelligence, druggability, clinical evidence, tractability, DepMap essentiality and safety liabilities. Amass adds that the genes carry cross-links to drugs, trials and publications, which covers his last question. The tools are `search_amass_genecore_records` and `get_amass_genecore_record`.